Yesterday the model playing the calendar service in Samir's tests gave exactly the replies he wanted. He is now scrolling through output, planning to copy them into a notes file for his scheduling plugin for Claude Code.

`claude plugin eval` (Claude Code v2.1.269 or later) has probably saved them already. A `type: agent` mock is one where the judge model answers as an MCP server. When a run completes without an error or abort, Claude Code stores each answer such a mock gave in `mock-recordings/` under the results directory.

Samir opens `ADOPT.txt` there. It lists each recording along with the `.replay/<server>/` directory to copy it into, beside the mock that produced it. Once copied, the recording answers the identical call in later runs.